A recipe-sharing site lets people log in with their Claude account, and the developer wonders how the backend can tell a real login token from one that somebody made up.

Sign in with Claude, a Beta Service on Claude Platform, answers this with signatures. Anthropic signs each ID token that comes from a sign-in with Claude, so the app can check that the token is real. The signature uses one of two algorithms, ES256 or RS256, and the token's header names the one used in its `alg` value.

The recipe site's backend therefore verifies the signature, either through its login library or with its own code against Anthropic's keys. An app gets ES256 until it is switched to RS256 in the Claude Console. Once the signature passes, the backend goes on to check the ID token's claims.